During code review for a voice-notes organizer, someone notices that `try`/`except ValueError` surrounds a single line, `response = stream.get_final_message()`. The Python app runs a manual loop over `client.messages.stream(...)`, and its tools set `"eager_input_streaming": True`.

The guard is too narrow. Tool-input JSON that the Anthropic Python SDK cannot parse at all raises `ValueError` from the stream iterator, so the guard has to wrap the stream:

```python
try:
    with client.messages.stream(
        model="claude-opus-5-6",
        max_tokens=64000,
        tools=tools,
        messages=messages,
    ) as stream:
        for event in stream:
            if event.type == "input_json":
                print(event.partial_json, end="", flush=True)
        response = stream.get_final_message()
except ValueError:
    ...  # re-issue the turn, with a retry cap
```

No `tool_use_id` exists to answer at that point, so the turn is re-issued a bounded number of times. Truncated or merely malformed input may not raise, so `stop_reason == "max_tokens"` and input validation still need checking.